At an architecture firm, Elena writes scripts on Windows that process drawings stored on the office file server. She tried to give Claude Code access to the shared folder by its address starting with two backslashes and got a refusal message.

That address is a UNC share, a kind of network path. Claude Code 2.1.257 (September 1, 2026) changed all three ways of adding a directory to refuse network paths with a message before touching them:

- the `--add-dir` flag
- the `/add-dir` command
- the `additionalDirectories` setting

The refusal covers UNC shares and `/net/<host>` automounts, so switching from the command to the setting gives the same result. On Windows, the way through is a mapped drive letter. Elena maps the share to a drive letter and passes a path on that drive to `/add-dir`.